Printing Claude's output as it is generated means following each piece of content, whether text or a `tool_use` call, as it opens, grows and closes. A Messages API stream announces the opening with `content_block_start`, sends each token or chunk in a `content_block_delta`, and marks the end of the block with `content_block_stop`.

```typescript
// TypeScript SDK; stream comes from client.messages.stream({...})
for await (const event of stream) {
  switch (event.type) {
    case "content_block_start":
      console.log(event.content_block.type);
      break;
    case "content_block_delta":
      if (event.delta.type === "text_delta") process.stdout.write(event.delta.text);
      break;
    case "content_block_stop":
      console.log("\n[block finished]");
      break;
  }
}
```